The Claude Team plan for scientists comes with a statement from Anthropic about research data: Claude does not train on users' conversations, uploaded files or research data. Anthropic says that unpublished findings, grant drafts and proprietary datasets stay private. Admins on the plan can also configure data retention policies for their team.